One houseplant-care assistant ships in two forms, a terminal tool for nursery staff and a web page for customers. Both stream advice from the Claude API through the TypeScript SDK, and the team assumed that a single display routine would serve them equally.

The two targets call for different handling. In the terminal, `process.stdout.write()` flushes output, so each piece shows immediately:

```typescript
stream.on("text", (delta) => process.stdout.write(delta));
```

On the web page, rendering every small piece can mean excessive DOM updates, so consider buffering a few tokens first:

```typescript
let pending: string[] = [];
stream.on("text", (delta) => {
  pending.push(delta);
  if (pending.length >= 4) {
    render(pending.join(""));
    pending = [];
  }
});
await stream.finalMessage();
render(pending.join(""));
```

The `render` function and the batch size of four are the app's own choices. The final call displays whatever remains.